A community radio station stores each show's running order as a plain file, one item per line. Producers ask Claude to check part of a long programme or to slot in a traffic bulletin, and the developer needs to know which inputs will arrive.

Two commands of the Claude API text editor tool (`text_editor_20250728`) apply. `view` takes `path` and an optional `view_range`. `insert` takes `path`, `insert_line` and `insert_text`, and the handler places the text after line `insert_line`:

```json
{"command": "insert", "path": "breakfast.txt", "insert_line": 6, "insert_text": "Traffic bulletin\n"}
```

Here the bulletin follows line 6 and becomes line 7. An `insert_line` of `0` means the beginning of the file, which is how a station ident gets placed ahead of the first item. As with any command of this client-executed tool, the handler first verifies that `path` lies within the project root.